**Do I have to clone my Claude Managed Agents agent to run a single session with a different geography, or without a pin at all?**

No clone is needed. `inference_geo`, which pins the geography serving model requests, can be controlled in two places: on the agent, or in a `model` override supplied at session create. The override affects that one session. To set a pin, include the field in the override's `model` object:

```json
{"id": "claude-opus-5-6", "inference_geo": "global"}
```

To clear the agent's pin, leave the field out, since the override replaces the agent's `model` object in full. Make the choice before creating the session, because the pin then stays the same for the session's whole lifetime. Any pin you set must be permitted by the workspace's `allowed_inference_geos`.